**`CLAUDE_CODE_SKIP_PROMPT_HISTORY` and `CLAUDE_CODE_CHILD_SESSION`**

`CLAUDE_CODE_SKIP_PROMPT_HISTORY` is a variable that turns off transcript saving in Claude Code when it is set. `CLAUDE_CODE_CHILD_SESSION` is a marker with the same effect on a session that inherits it. Claude Code warns about each case with its own session saving warning:

```text
Transcript saving is off — CLAUDE_CODE_SKIP_PROMPT_HISTORY is set
Transcript saving is off — inherited CLAUDE_CODE_CHILD_SESSION marker
```